**Q: I have a formatting preference I want Claude to follow in all my work, plus one tool I'd like hooked up. Do I really have to wrap that in a whole plugin? Feels like overkill.**

You don't. Skills and connectors can live outside plugins. A skill is knowledge or a workflow that shapes how Claude works, and it can be as small as a few lines describing a formatting preference. A connector links Claude to one of your tools. A plugin is a group of files that can include both to teach Claude a specific job.

For personal context that applies across everything you do in Claude and isn't tied to one plugin, add the skill or the connector by itself.